To save effort, a developer of a property-maintenance scheduler wants to put one credential in a configuration file mounted by every agent container. A teammate asks which credential the worker in each container really authenticates with, and whether remembered tenant notes need a second one.

In a self-hosted Claude Managed Agents environment, every claimed work item carries its own `work.secret`. The orchestrator passes it in as `ANTHROPIC_WORK_SECRET`, and it is the per-session credential used by the worker inside the container. The same value covers memory stores, the persistent files attached to a session, so no second credential is involved. A shared file is the wrong place for it: the secret belongs only in the sandbox serving that one session, and it must never be logged.

```python
container_env["ANTHROPIC_WORK_SECRET"] = work.secret  # this session's container only
```